Get Session Thread (Amazon Bedrock), part of the Claude API's beta Managed Agents interface, is called on the regional Bedrock host. The AWS Region is part of the hostname, and the `/anthropic/v1/` path follows it:

```
https://bedrock.$AWS_REGION.amazonaws.com/anthropic/v1/sessions/$SESSION_ID/threads/$THREAD_ID
```

Here `$AWS_REGION` stands for the Region, `$SESSION_ID` for the session that owns the thread, and `$THREAD_ID` for the thread being retrieved.